A ski-trip planner has Claude read snow reports in a browser. The developer already vets each address Claude navigates to and filters page requests in Playwright, and wonders if the container still needs network rules.

It does. With the browser toolset, in beta in the Claude Platform Python and TypeScript SDKs, those two checks leave gaps. The URL policy, the function that approves `navigate` URLs, doesn't see where a hostname resolves. Request interception in the driver can't see every request the browser makes.

An egress policy, a set of outbound rules that the container's network enforces, covers both. It should block link-local and private ranges, allow only the hosts the task needs, and limit DNS to the container's resolver. One limit remains: rules enforced outside the container, such as a cloud firewall, don't see loopback inside it.